**Did my agent actually receive any advice?**

*New here. I configured `claude-opus-5-6` as the advisor (the model my agent consults mid-turn) in Claude Managed Agents. The `agent.thread_message_received` event holds only a placeholder, so I worry the agent got nothing.*

It got everything. Claude Opus 5.6 is a redacted advisor: the agent reads the full advice server-side, while clients see this as the message content:

```json
[{"type": "redacted"}]
```

Looking elsewhere won't reveal the text, because every client surface shows that same placeholder. Treat it as something you receive only. Clients cannot send `redacted` blocks, and an event that contains one is rejected with a 400, so filter them out if your code reuses received content in events it sends. Managed Agents is in beta.